**The time limit of chat and the alternative**

A chat with an AI needs the user to steer each step, which means the time savings stop when the user leaves. The alternative is to delegate an entire workflow and to have a way of telling whether its output deserves trust. Claude Academy's AI Fluency for Scientists (beta) course draws this distinction and names the second approach working agentically.